**How Claude Managed Agents resolves a list of delegates**

In Claude Managed Agents (beta, header `managed-agents-2026-04-01`), a lead agent names the saved agents it may hand work to inside its `multiagent` block. With the `multiagent_20261001` type, which Amazon Bedrock does not offer, there are two such lists. `subagents.predefined_agents` holds agents for direct delegation, and `workflows.predefined_agents` holds agents for dynamic workflows, which are programs that run many agents in the background. Both lists obey the same structural rules.

The first rule concerns time. Creating or updating the lead agent takes a snapshot of its configuration, lists included. Each referenced agent is fixed at the version resolved in that moment. If you later edit a reviewer agent's definition, a lead that lists the reviewer continues to use the earlier version. Moving to the newer one requires an update of the lead agent whose `subagents.predefined_agents` list references that version. Updates that omit the list leave the existing pins alone.

Depth is the second rule. Delegation extends one level down. An agent that has `multiagent` set on its own definition cannot be a list entry, and trying it makes the create or update request fail with a 400 validation error.

Breadth is the third. The `subagents` list accepts up to 20 unique agents, and the `workflows` list has its own allowance of 20, because the cap is counted per list. The cap restricts distinct entries only. A lead agent can call several copies of one subagent, as long as the session stays within its thread limit.